**Surely the Claude Security patch reviewer can just describe a minor, unrelated attack path in its write-up and skip the numbered line for it?**

It can't. According to the patch review brief in the Claude Security plugin for Claude Code, only the closing lines of the reviewer's reply reach the user: the numbered attack-path lines and the final `PATHS: <how many>` line. A path described only in the prose above them would never be seen. The brief therefore requires a line, in the form `1 | <kind> | <the request and the code it reaches>`, for each concrete attack path that the reply tells of. That includes a `set_aside` path, the kind used for one that is pre-existing and unrelated to the finding being patched.